**What a 200 means when removing a Code Artifact**

A 200 status from the Claude Compliance API's Code Artifact deletion call signals two things: the deletion has been initiated, and the Artifact is claimed. Removal of the content finishes asynchronously. The operation is destructive and irreversible, and it permanently removes every version along with the Code Artifact itself. It is requested with the DELETE method on the Artifact's `artifact_id`, through the endpoint named Delete Code Artifact:

```
DELETE /v1/compliance/apps/code/artifacts/{artifact_id}
```